# Decision guide: stopping Claude Desktop devices from moving between organizations

On Claude Desktop 2.37337.0 or later, signing in can move a device to the configuration of any organization that uses the Enterprise Admin Console and has the user as a member. That organization need not be yours. The right response depends on where the device should end up.

| Goal | What to do in the device's managed profile |
|---|---|
| Stay on a profile that says what the app connects to | Set `deploymentMode` to `3p` |
| Stay on standard Claude Desktop | Set `deploymentMode` to `1p` |
| Allow a move to your organization only | Set `forceLoginOrgUUID` |
| Stop users dismissing **Switch and restart** | Leave an app-behavior-only profile unchanged and require users to switch |

**With `deploymentMode`,** the app ignores the admin console, and a device that has already moved drops the console's configuration at its next launch. Versions before 4.16336.0 also need `disableDeploymentModeChooser`.

**With `forceLoginOrgUUID`,** other organizations' console configurations are ignored, and devices already on yours remain there. If the profile also sets an inference provider, the device runs on that provider unless a user signs in with a claude.ai account.

**Before editing a profile,** check what it contains. On a device that uses the admin console, adding any of these keys to a profile that sets only app-behavior keys changes which settings apply. `deploymentMode` at `3p` or `1p`, or `disableDeploymentModeChooser` at `true`, turns the profile into the device's entire configuration and ends its use of the console. That makes those two keys the wrong tool for **Switch and restart**, the prompt that offers to move a user into your organization.